The `organization_id` query parameter of List Connector Request Blocks, a beta Claude API endpoint for Claude Enterprise organizations, lets certain keys read a child organization instead of the one the key was created in. It works this way for a `read:compliance_org_data` or `read:org_audit` key created for all of a parent organization's linked organizations. The value is the child's UUID or its `org_`-prefixed ID, and anything else returns 400. A 404 comes back for an organization that is not a child of the key's parent or where the Connectors API is not available.